**await runner in the Claude TypeScript SDK**

`await runner` resolves to the final assistant message of a tool runner session. The tool runner is a beta feature of the Claude SDKs that handles the exchange of tool calls and tool results, and the awaited value arrives only after that exchange has settled. Text can then be read from the message's content blocks. Below, `client` is the SDK client, `messages` is the conversation, and both tools come from `betaZodTool()`.

```typescript
const runner = client.beta.messages.toolRunner({
  model: "claude-sonnet-5",
  max_tokens: 1024,
  messages,
  tools: [weatherTool, forecastTool],
});

const finalMessage = await runner;
for (const block of finalMessage.content) {
  if (block.type === "text") console.log(block.text);
}
```